**`BetaManagedAgentsBedrockSessionThreadAgent`**

`BetaManagedAgentsBedrockSessionThreadAgent` is the agent snapshot on a session thread in the beta Claude Managed Agents API on Amazon Bedrock. Its `type` is `"agent"`, and it contains:

- `id`: the agent's unique identifier
- `name`: a human-readable name
- `description`: what the agent does, null if unset
- `system`: the system prompt, null if unset
- `model`: the model the agent uses
- `mcp_servers`: MCP servers it connects to
- `tools`: available tool configurations
- `skills`: folders of skills, with `{session_id}` filled in
- `version`: the agent version the snapshot was taken from